"We attached our encryption key earlier, so are Anthropic employee views being logged for us?" The answer cannot be inferred from the key. An organization with a customer-managed encryption key (CMEK) already in place may or may not have this logging enabled. To find out, it contacts its Anthropic account representative and asks whether the feature, Access Transparency, is on.